**Grading the outputs of a Claude application**

Grading is the part of an eval that turns each output of a Claude-powered app into a score. Two kinds of grader are contrasted here. A programmatic check is code that tests a property of the output. An LLM grader, also called a model judge, is a language model that scores the output against a rubric, a written description of what counts as good.

Where a programmatic check exists, it is the preferred choice. Consider an app that extracts a delivery date and writes a short note to the customer. Code can compare the date with the expected value, so no judge is needed for it. The quality of the note has no such test and is a candidate for a model judge.

Model judges are convenient, and their verdicts are usually reasonable. They have two known weaknesses: they can be gamed, and they can latch onto surface features of a response. For that reason a rubric should not be locked in until a person has read examples that the judge has graded.

This review belongs to a broader requirement. The person who depends on the eval signs off on two things, the input examples and the grading method. Plausible inputs paired with a reasonable-sounding rubric, produced without that review, yield an eval that no one trusts.

Scores need a sanity check as well before anyone reports them. Every metric on every row should be present and plausible. A grade that comes out identical for all cases is almost never a real measurement, and the same suspicion applies to a `$0.00` in `cost_usd`, a `0.0` in `latency_s`, or a `usage` field with nothing in it.